**Q: So we've got a model picker in our internal tool, and everything runs on Claude Platform on AWS. Which choices let us slip in a new system instruction after the chat has already started?**

Ten models do. Claude Platform on AWS offers mid-conversation system messages on Claude Fable 5.2, Claude Fable 5.1, Claude Fable 5, Claude Opus 5.6, Claude Opus 5.5, Claude Opus 5, Claude Opus 4.8, Claude Sonnet 5.6, Claude Sonnet 5.5 and Claude Haiku 5.5.

Your picker needs just one list, because the Messages API and Managed Agents support the same ten. The mechanics differ by product. A Messages API request appends a message with `role` `"system"` to `messages` where the instruction should begin. A Managed Agents session receives a `system.message` event, which holds for that turn and all later turns.